**Note to a new teammate: "Microsoft Foundry" means two model lists**

You asked whether our build agent can use async tools on Microsoft Foundry. With this Messages API feature, we report a slow tool call as still running and send the real result later. The answer depends on who hosts the model, so always read the words in parentheses.

Microsoft Foundry (hosted on Anthropic) shares the fourteen-model list of the Claude API and of Claude Models on Google Cloud, whether Anthropic managed or Google managed:

- Claude Fable 5.2, Claude Fable 5.1, Claude Fable 5
- Claude Mythos 5.2, Claude Mythos 5.1, Claude Mythos 5
- Claude Opus 5.6, Claude Opus 5.5, Claude Opus 5, Claude Opus 4.8
- Claude Sonnet 5.6, Claude Sonnet 5.5, Claude Sonnet 5
- Claude Haiku 5.5

Microsoft Foundry (hosted on Azure) supports half as many:

- Claude Opus 5.5, Claude Opus 5, Claude Opus 4.8
- Claude Sonnet 5.6, Claude Sonnet 5.5, Claude Sonnet 5
- Claude Haiku 5.5

The seven that drop out are all three Claude Fable models, all three Claude Mythos models, and Claude Opus 5.6. An agent on Claude Opus 5.6 thus has async tools when hosted on Anthropic and lacks them when hosted on Azure, whereas Claude Sonnet 5.6 has them on both.

The same habit helps beyond Foundry, since async tools exist only on select models and the set varies by platform. The remaining platforms that offer them are Amazon Bedrock, Claude Platform on AWS, and Amazon Bedrock (bedrock-runtime). That last one requires InvokeModel rather than Converse and excludes AWS GovCloud.